After receiving a university login for Claude, a chemistry lecturer began uploading draft lab handouts and wondered who was actually in charge of the account holding them. He had guessed it was either him or his department chair. In Claude for Education, Anthropic's commercial product for universities, the answer is the Primary Owner. This is the person the university's organization has designated for that role, and the Primary Owner manages the lecturer's Claude for Education account along with all the data associated with it. The lecturer uses the account, but he does not manage it in that sense. To learn more about how his account is run, he can contact his university's administrator or administrators, since Anthropic encourages Claude for Education users to bring account questions to them.